In code review, a developer on a bike-share maintenance planner is asked when her listener should quit. Her draft exits at any error and at any pause.

For a session on a self-hosted Claude Managed Agents server, both rules are too eager. The server can retry a failed model call and finish the turn, so a `session.error` should be reported while reading continues. An idle event whose `stop_reason.type` is `requires_action` marks a pause for a tool call, so it shouldn't end the loop. With the Python SDK, where `client` is an `Anthropic()` instance:

```python
with client.beta.sessions.events.stream(session_id) as stream:
    for event in stream:
        match event.type:
            case "session.error":
                error_message = event.error.message if event.error else "unknown"
                print(f"\n[Error: {error_message}]")
            case "session.status_idle":
                if event.stop_reason.type != "requires_action":
                    break
            case "session.status_terminated":
                break
```

Any other idle event ends the loop, and so does `session.status_terminated`.